User-owned remote sessions in the Compliance API, whose session endpoints are limited to Claude Enterprise organizations, carry their owner's `id` and `email_address` inside the `user` object. Both `agent_id` and `started_by_user` are `null` on them. Ownership is exclusive: a session belongs to a user or to an agent, and never to the two at once. The `email_address` value becomes `null` if the owner is no longer a member of an organization that the Compliance Access Key can read.